The Claude Code + Cowork HIPAA configuration saw two auto mode changes in Claude Code 2.1.326. Terminal and VS Code sessions in organizations with this configuration now start in auto mode by default, and the `disableAutoMode` setting turns that off. Second, on a direct Anthropic API connection, the server-side classifier now checks auto mode actions for these organizations, as it does for other organizations.